**Q: I run `claude remote-control` from a top-level directory and then start sessions in its subfolders. Do those sessions load each subfolder's project config as if I'd trusted it?**

Only if you trusted that subfolder or its repository. Otherwise, a Claude Code Remote Control session started in a subfolder of the directory that `claude remote-control` serves handles project configuration the way `claude -p` does in a never-trusted folder. In practice, settings-file hooks, the `env` block and helpers such as `apiKeyHelper` are used, and `.mcp.json` servers connect without asking. The `permissions.allow` rules and `additionalDirectories` in `.claude/settings.json`, subagent frontmatter hooks, inline subagent `mcpServers` and any `headersHelper` on a `.mcp.json` server go unused until the subfolder or its repository is trusted.